# Files and Skills in the Anthropic Java SDK: from beta to general availability

Two August 2026 releases of the Anthropic Java SDK carried the Files and Skills APIs out of beta. Version 2.56.0 (2026-08-19) reflected both APIs becoming generally available (GA), and it also added the computer use and browser use toolsets. Version 2.59.0 (2026-08-27) then brought the beta namespaces into line with GA.

From 2.59.0, `client.beta().files()` and `client.beta().skills()` no longer attached the dated headers `files-api-2025-04-14` and `skills-2025-10-02`. Their responses matched those of `client.files()` and `client.skills()`, apart from model class names prefixed with `Beta`. The old shapes did not vanish from the API at that point: a raw HTTP request that kept sending one of the headers kept receiving them.

For files, the visible change was pagination. Listing through the beta service produced a `FileListPage` over a `FileListPageResponse`, whose accessors are `data()` and `nextPage()`:

```java
FileListPage page = client.beta().files().list();
```

`FileListParams` took `page()` and `ids()` where it had used `beforeId()` and `afterId()`, and `hasMore()`, `firstId()` and `lastId()` left both the page and the response. The `autoPager()` method stayed the same.

Skills changed in how versions are identified and removed. `BetaSkillVersion` and `BetaDeletedSkillVersion` took over from the `Version*Response` classes. A version lost its Unix-timestamp `version()` field and was addressed by `id()`, a value of the form `skver_…`. Deletion changed its behavior as well as its type: `client.beta().skills().delete(...)` had refused while any version existed, but it began deleting the Skill and every version at once, and it returned `BetaDeletedSkill` rather than `SkillDeleteResponse`.